The Thumbtack plugin for Claude, which helps users find and hire local home service pros, provides four tools. Its marketplace listing names them as follows:

- `Search_home_service_pros`
- `filter_home_service_pros`
- `get_reviews_for_pros`
- `get_category_recommendations`

As listed, the first name begins with a capital S, while the other three are written entirely in lowercase.